The Anthropic Startups Program is for startups that work with Anthropic's venture capital (VC) partners. As listed in Anthropic's Founder's Playbook, it provides three things: free API credits, the highest tier of publicly available rate limits, and invitations to exclusive founder events and workshops.